The "so what" line is one of three required parts of every cluster (a themed group of posts) in a digest from Field monitor, a Claude Managed Agents quickstart. It says whether a finding changes how a builder should work today or is lab-only. The other two parts are a one-paragraph synthesis and the 2-3 strongest sources. Separately, the digest includes a "who to follow" delta: the people whose posts drove the most discussion in the window, judged by HN points, citations and RT velocity.